Anthropic's page for the webinar "Building Products on Claude Opus 4.6 — A Customer Success Story with Shortcut and Hex" makes a claim about the model's effect on young companies. It says that Claude Opus 4.6 "changed the game" for some of Anthropic's startups. The claim is Anthropic's own, it covers some startups rather than all, and it introduces a session with speakers from Shortcut and Hex.